**The `c` key at the Claude Code login prompt**

Pressing `c` at the Claude Code login prompt copies the authentication URL. It is meant for SSH sessions and for any case where login opens a browser on the wrong machine. The sequence has three steps: press `c` to copy the URL, open that URL in a browser on your local machine, and paste the code you receive back into the terminal.